**Ordering the launch tasks correctly**

The launch plan for a vineyard harvest-scheduling assistant lists "configure workspace" first and "create cloud bucket" as a later, nice-to-have item. The developer doubts that order.

For Enterprise Frontier Safeguards (EFS, in beta), the bucket isn't optional. The workspace's **Enterprise Frontier Safeguards** card has a setting named **Sealed Safety Data storage**, which sets where Anthropic sends Sealed Safety Data: prompts, responses, and model reasoning, encrypted in Anthropic's format for automated safety monitoring. The setting is required, and it offers only the customer's own storage, with no Anthropic-managed choice. The plan should therefore move bucket creation ahead of workspace configuration. The card's other setting, **Safety Case and Transcript storage**, handles different data and is optional only on Claude Platform.